A traveler who needs an SUV for Tahoe, or a convertible for the coast, can describe those plans to Claude and receive vehicle recommendations suited to the trip. That is the promise made by the listing for Turo, the car rental search plugin in the Claude marketplace. The listing claims that the recommendations are tailored to the plans described and arrive "in seconds."